**How to get started with the Deepgram notebook in the Claude Cookbooks**

These steps follow the Deepgram README in Anthropic's Claude Cookbooks repository (anthropics/claude-cookbooks), which offers a Pre-Recorded Audio Notebook for transcribing pre-recorded audio with Deepgram.

1. Sign up at the Deepgram Console, at console.deepgram.com/signup. According to the README, the Console is where a developer gets a free Deepgram API key and free credits. With them, the README says, one can start building on Deepgram's speech, text and intelligence APIs, whose reference is at developers.deepgram.com/reference/.

2. Open the Pre-Recorded Audio Notebook. Its purpose is to take audio that was recorded earlier and transcribe it through Deepgram.

3. Look at the resources that the README recommends for getting started. The API Playground is at playground.deepgram.com. Deepgram's starter apps live in the deepgram-starters organization on GitHub.

4. Read further when questions arise. The README links to Deepgram's documentation at developers.deepgram.com/documentation/ and to its blog posts at deepgram.com/learn.

5. Ask the community if something remains unclear. The README invites questions and comments in Deepgram's GitHub Discussions, at github.com/orgs/deepgram/discussions, and on Deepgram's Discord server.

The Deepgram key from step 1 is issued through Deepgram's own Console. The cookbook's main README separately notes that making the most of the repository's examples calls for a Claude API key.